A customer whose eligibility mark dates from when the platform held only the zero data retention (ZDR) terms needs that mark replaced. The platform begins by completing its organization setup, with the Enterprise Frontier Safeguards (EFS) terms included. Its Anthropic account team then confirms that marking this customer for EFS is allowed. Next, the customer's ZDR requests are paused or shifted to 30-day retention. With that done, the platform removes the old mark, applies a new one and checks the customer's status. This sequence is how a ZDR-marked customer is moved to EFS.